To decide whether the model has finished, Felix's recipe-planning MCP server searches each reply for phrases such as "in conclusion". The check misfires often.

Model Context Protocol sampling with tools, available with clients that declared `sampling.tools`, reports this in the `stopReason` field of the client's result. `stopReason: "toolUse"` marks a result in which the LLM requests tool calls. `stopReason: "endTurn"` marks the final text response:

```json
{
  "role": "assistant",
  "content": {"type": "text", "text": "Pasta is the quicker option tonight."},
  "model": "claude-3-sonnet-20240307",
  "stopReason": "endTurn"
}
```

Felix branches on that field. On `toolUse` his server runs the tools; on `endTurn` it processes the result and may continue the conversation. Sampling is deprecated as of protocol version `2026-07-28`. New implementations SHOULD NOT adopt it, and existing ones SHOULD migrate to LLM provider APIs directly.